Anthropic's incident response agent is a Claude agent that starts work when an alert fires. It reviews the production logs, root-causes the bug, writes the post-mortem and in some cases writes the code change that fixes the bug. It cannot deploy that fix. According to Deputy CISO Jason Clinton, it is a single-purpose system account agent with three permissions: it can write new docs, post in company channels and access production logs. The fix has to come from a separate agent-human reviewer system, which contains the blast radius of pushing code to production.